# Timeline: when each `limited` networking rule takes effect

A cloud environment in Claude Managed Agents (beta) is defined once and reused by sessions, each with a fresh Linux container. Under `limited` networking, different rules apply at different moments, and knowing the moment narrows down a failure.

**Stage 1: the environment request.** If the configuration contains `packages` (software installed into the sandbox ahead of use), `allow_package_managers` has to be `true`. Its default is `false`. This Python SDK call gets a 400 error even though it lists the registry hosts:

```python
environment = client.beta.environments.create(
    name="etl-jobs",
    config={
        "type": "cloud",
        "packages": {"pip": ["sqlalchemy==2.0.30"]},
        "networking": {
            "type": "limited",
            "allowed_hosts": ["pypi.org", "files.pythonhosted.org"],
        },
    },
)
```

**Stage 2: session creation.** While `allow_mcp_servers` is `false`, every declared MCP server needs its host in `allowed_hosts`. That covers servers declared by an agent the session's agent can delegate to. A missing host yields a 400 error at this point.

**Stage 3: package installation.** Entries in `packages` install before the agent can run anything. Go modules from hosts outside Anthropic's list of well-known public module hosts may depend on the Go settings `GOPRIVATE` or `GONOSUMDB`, which cannot be set yet. Keep those modules out of `packages` and install them during the session.

**Stage 4: the agent's own commands.** Here the agent runs `go env -w GOPRIVATE=go.example.com` before fetching, and it repeats the command in each session. Multiple hosts are joined with commas. If `GONOSUMDB` is set as well, it has to name every `GOPRIVATE` host. Both settings stop Go from checking a module against the checksum service `sum.golang.org`, so apply them only to hosts you trust.